A weather tool might be needed for the first few turns of a Claude API conversation and be pointless afterward. With the Go SDK's tool runner, a beta feature that loops over tool calls automatically, the program can drop that tool during the run, and it can bring in a new one as well. First put `anthropic.AnthropicBetaInlineTools2026_09_15` in `Betas`. Then the methods to call on the runner are `RemoveTools(tool)` for dropping and `AddTools(tool)` for adding.

```go
runner.RemoveTools(weatherTool)
```